**Q: eval-audit-and-sweep skill: what's the first thing Claude looks for?**

The eval itself. Step one of the eval-audit-and-sweep skill, from the "Picking the Right Model" workshop materials in anthropics/cwc-workshops, is "Locate the eval." Claude is told to find three things: the golden set, the judge/scoring function that grades outputs, and the entrypoint that runs one full pass of the eval. If the user has not pointed at a specific directory, the skill instructs Claude to ask. This step comes before Claude decides whether to run the audit phase, the sweep phase or both, so naming your eval's directory up front saves that question.